An entry in `.mcp.json` shows that a connector was declared, and treating it as proof would mislead users into believing a tool works when it does not. For that reason Anthropic's commercial-legal plugin reserves the ✓ mark for integrations where an MCP (Model Context Protocol) tool call went through successfully. A configured connector that has not been tested gets ⚪ and one line explaining how to confirm it. Claude receives this rule from the cold-start-interview skill in anthropics/claude-for-legal.